**How the Claude API describes what a person does after opening an action URL**

In the Claude API's beta user profiles, an action URL is a link to the Verification Portal, and the person who opens it takes an action. A field named `type` serves as the discriminator that tells which action it is. The Action URLs reference lists one member for this action, `BetaUserProfileEnrollEndUserAction`. The type that represents the action is called `BetaUserProfileAction`, written as `BetaUserProfileAction = BetaUserProfileEnrollEndUserAction`.